Elena opens an automated pull request and finds the bot has closed it with a comment.

The Sentry autofix host (anthropics/claude-quickstarts) runs an end-of-session recheck that fails closed, and the comment says which of two causes applied. Commits may have landed after the pull request opened and no longer pass inspection. That is possible only if revoking push access failed, logged as "could not revoke push access", and Elena should then read those commits and the Sentry event. Alternatively, GitHub could not be read three times in a row, in which case she checks the commits and reopens the pull request.

A separate `open_pull_request` error, "No commits between", means the push failed or went to another branch. The session in the Console shows what happened. A rejected push to the base branch is the protection working.